Which Claude models can write a 250,000-token response? The question comes from a developer whose tool converts aircraft-hobbyist wiki dumps into single long reference books, and who lets customers choose a model from a dropdown.

Outputs of that size need the Message Batches API and the `output-300k-2026-03-24` beta header, which allows up to 300k output tokens. Nine models are named as supporting it:

- Opus: Claude Opus 5.5, Claude Opus 5, Claude Opus 4.8, Claude Opus 4.7 and Claude Opus 4.6
- Sonnet: Claude Sonnet 5.5, Claude Sonnet 5 and Claude Sonnet 4.6
- Haiku: Claude Haiku 5.5

The developer can enable the "whole book in one pass" option only for those dropdown entries. Claude Opus 5.6, Claude Sonnet 5.6 and Claude Fable 5.2 do not appear among the nine, and the header remains a beta.